A dance instructor planning next term's classes sometimes thinks in styles of music and sometimes has only a keyword in mind. He asks whether one add-on for Claude offers both ways in. The Melon plugin in the Claude marketplace lists two groups of tools, meaning named functions the plugin provides, whose names match them. Three are genre tools: `genre_get_main_genres`, `genre_get_sub_genres` and `genre_get_content`. Three are search tools: `search_content`, `search_get_suggestions` and `search_musicstories`. The Melon listing says users can search for songs and playlists using Melon charts and trending keywords. To try it, he selects "Add to Claude" on the page at claude.com/marketplace/plugins/melon. According to that listing, the service is currently available in Korean only.